Yuki records programming tutorials and wants Claude Code's terminal to show viewers more of the reasoning and fewer distractions. The timing line after each answer and the rotating hints clutter her videos, while the thinking appears only as a collapsed stub.

Four Claude Code display settings help:

- `showThinkingSummaries` shows summaries of Claude's thinking instead of a collapsed stub.
- `showTurnDuration` can hide the "Cooked for" duration after each response.
- `spinnerTipsEnabled` can hide the tips in the spinner while Claude works.
- `showClearContextOnPlanAccept` shows a "clear context" option on the plan accept screen, which she can use when moving from planning to coding on camera.

All four are allowed in any settings file, so Yuki can choose between user (`~/.claude/settings.json`), project (`.claude/settings.json`), local (`.claude/settings.local.json`) and managed settings.